Each entry in `items` of the `anthropic_telemetry_destinations` data source (Anthropic Terraform provider) describes one telemetry destination through ten read-only attributes. `id` is the unique `tdst_...` ID, and `display_name` is a human-readable name that is null when none was set. `created_at` and `updated_at` are times. `endpoint_url` and `header_names` describe the endpoint and its registered request headers. `state` says whether the destination receives deliveries, `traces` holds settings for the traces it receives, `delivery_health` holds the most recent delivery results, and `workspaces` says which of the organization's workspaces it covers.